The pull request template of anthropics/claude-code-playground, Anthropic DevRel's GitHub repository of Claude Code setups, skills and demos, has a pre-flight checkbox with two requirements about code. Every code file must carry the copyright and SPDX header. The entry being added must also run from a clean checkout with placeholder config only. The line in `.github/pull_request_template.md` reads:

```markdown
- [ ] Every code file carries the copyright and SPDX header; the entry runs from a clean checkout with placeholder config only
```